Yuki maintains an internal status page listing which of her company's domain names count as confirmed for the Claude directory. It flips a name to "unconfirmed" whenever the latest check fails to find the DNS record, and that may be wrong.

The page draws on `claude_directory_domain_checked` activities from GET `/v1/compliance/activities` in the Compliance API, each recording a check of whether the organization controls a domain name it added. Yuki has been using `result`, which describes only what one check found. The field for her purpose is `proven_after_check`, which says whether the domain name is proven after this check. The two can differ: a domain name that an earlier check proved can stay proven when this check does not find the proof. Because `proven_after_check` is optional and can be a boolean or null, her code must handle a missing or null value.